**Who in my company hands me a key for Claude Enterprise spend limits, and how do I send it once I have it?**

Ask your organization's primary owner. The Spend Limits API authenticates with an Enterprise Admin API key, and the primary owner creates that key in claude.ai and picks its scopes (the permissions it carries) at the same time. Tell them what your integration does, since reading needs `read:spend_limits` and changing things needs `write:spend_limits`.

In a cURL request, two headers go together: `x-api-key`, which holds the Enterprise Admin API key, and `anthropic-version`, which selects the API version. The SDKs and the `ant` CLI send `anthropic-version` on your behalf. All of this applies to Claude Enterprise organizations only, as Claude Console organizations cannot use this API.